**Compliance step of the developer portal**

Compliance, the ninth step of the Claude Connectors Directory developer portal, presents seven policy acknowledgments to the connector author. They cover the directory guidelines, first-party API usage, financial transactions, AI media generation, prompt injection, conversation data collection, and public documentation. All seven are required for the MCP connector submission.